Short-lived namespaces come and go on the Google Kubernetes Engine (GKE) cluster behind a robotics lab's experiment-notes assistant. The engineer would rather not pair each Kubernetes service account with a Google one just to let pods call the Claude API.

That pairing is optional, because Workload Identity Federation (WIF) has two routes on GKE. The first enables GKE Workload Identity and binds the Kubernetes service account to a Google service account with the `iam.gke.io/gcp-service-account` annotation. Tokens then come from the issuer `https://accounts.google.com`. The second skips the binding: pods use a projected `serviceAccountToken` volume and the cluster's own OpenID Connect (OIDC) issuer:

```text
https://container.googleapis.com/v1/projects/PROJECT/locations/REGION/clusters/CLUSTER
```

The second route suits this engineer. Its issuer is specific to the cluster rather than `accounts.google.com`, and the setup follows the WIF with Kubernetes pattern.